When a new law clinic student says "onboard me", "I'm new to the clinic" or "getting started", or when a semester begins, Anthropic's legal-clinic plugin (in the anthropics/claude-for-legal repository) has an onboarding skill intended for the moment. A student who wants the one-page reference card passes the `--card` flag:

```
/legal-clinic:ramp --card
```

Without the flag, the invocation runs the guided walkthrough. The skill is called ramp, and its plain form is:

```
/legal-clinic:ramp
```